A 400 error from Claude Fable 5.2 on a request that includes tools can come from trying to force a tool call. This model, whose ID is `claude-fable-5-2`, rejects forced tool use, so the field to check is `tool_choice`. If its type is `any`, the request is rejected, and the type `tool` produces the same 400 response. Code written to force tool calls has to drop both types before it targets Claude Fable 5.2.